Soil-moisture readings and weather forecasts pour into an irrigation-scheduling agent each time it calls a tool. By the fortieth field, most of its context is sensor output for fields that were scheduled long ago, and every old reading still counts toward the context window because previous turns are preserved completely.

Context editing on the Claude API targets this pattern. It manages conversation context as it grows, and one of its strategies, tool result clearing, clears old tool results in agentic workflows. The farm agent's problem is one specific kind of block piling up, so clearing those results addresses it directly. Trimming can help quality too, since accuracy and recall degrade as token count grows.

For the general case of a conversation that regularly nears the limit, the primary strategy is server-side compaction, in beta for Claude 4.6 and later models and Claude Mythos Preview.